**Trace context and delivery in Claude Platform API tracing**

*Our services already pass `traceparent` around. Can Claude Platform's OpenTelemetry API tracing work with that? Also, can I treat delivery to my destination as unconditional?*

On the first point, yes: API tracing on Claude Platform supports `traceparent` propagation. On the second, no. API tracing, the form of OpenTelemetry support that you set up by adding a destination through the Admin API or the Console, has delivery rules and limits, and it defines delivery errors. Plan for all three when you connect a destination: know the rules that govern delivery, know the limits, and be ready to recognize a delivery error. The API tracing page under OpenTelemetry on platform.claude.com spells out the propagation details and these delivery conditions.